**Glossary: five terms behind the EFS data retention exemption**

These terms come up when a company applies for Enterprise Frontier Safeguards (EFS, in beta) in Anthropic's Verification Portal.

**Covered Models.** The models that require data retention.

**Data retention exemption.** Permission for an organization to use supported Covered Models under Legacy zero data retention (Legacy ZDR). It helps only an organization that already has Legacy ZDR, because it doesn't switch Legacy ZDR on. The organization must be for internal use and must not have HIPAA readiness turned on. An exemption obtained through the EFS application leaves out Cyber Verification Program requests.

**Customer use.** The setting that applies to any product for people outside your company, whether or not they can prompt the model. The exemption doesn't reach such products. After the product's organization receives this setting in Finish setup, you can't reverse it yourself, so decide beforehand how the product will get supported Covered Models under Legacy ZDR.

**Promptable offering.** A product built on Claude in which outside people prompt the model and get open-ended responses. A company that has one can bring supported Covered Models under Legacy ZDR into its product only through the separate terms, and it must give that access to eligible customers alone.

**Separate terms.** Terms that the portal presents after approval, once an organization is set to **Customer use**. A company without any promptable offering has two options: it can accept them, or it can ask its account team or Anthropic support for the same access without them. That second option is unavailable to a company with a promptable offering.